**POSIX path normalization for Claude Code permission rules on Windows**

On Windows, Claude Code normalizes paths to POSIX form before it matches them against `Read` and `Edit` permission rules. `C:\Users\alice` becomes `/c/Users/alice`, so patterns are written against that form. `//c/**/.env` matches `.env` files anywhere on the C drive, and `//**/.env` matches them across all drives.

```json
{
  "permissions": {
    "deny": [
      "Read(//c/**/.env)"
    ]
  }
}
```